The browser use tool (`browser_toolset_20260801`), which lets Claude operate webpages in a browser run by your application, shares seven supported models across Amazon Bedrock (bedrock-runtime), Claude Platform on AWS, and Microsoft Foundry (hosted on Azure). Those models are Claude Opus 5.5, Claude Opus 5, Claude Opus 4.8, Claude Sonnet 5.6, Claude Sonnet 5.5, Claude Sonnet 5, and Claude Haiku 5.5. All three platforms offer the tool through the Messages API.